**So dynamic workflows in Claude Code are really for the big stuff, like a migration across a large part of a codebase?**

Yes. Anthropic's May 28, 2026 changelog entry presents dynamic workflows as the answer to jobs that are "too big for one agent in one pass." It gives two examples. One is a bug hunt across a whole service, and the other is a migration that touches hundreds of files, which is close to the case you describe.

For work of that size, Claude Code writes an orchestration script, runs tens to hundreds of subagents in parallel in a single session, and checks the results before they reach you. At announcement, the feature was a research preview on Max, Team, and Enterprise plans.